**Does a gifted Claude plan have fewer features?**

A recipient wondering whether a plan received as a present is a reduced version can expect the whole thing: every feature of the chosen plan is included. That is the coverage of a Claude gift subscription purchased while gifts were still available. Which features the recipient gets depends on the plan the giver picked. Buying a new gift is not possible at this time.